**Q: Who should get which Claude products first? I'd love a concrete example for a Claude Enterprise rollout rather than theory.**

Claude Academy's example company, Pluto, gives Claude chat and Claude Cowork to every group, which puts Claude in every unit's daily work. Claude Code goes to Engineering and Platform first, and connectors are scoped per group.

The exception is payments-eng, the dedicated group for Pluto's regulated Payments & Trust function. That group waits for Claude Code until visibility reporting is in place, and its connectors are read-only. Pluto's objective includes having no security escalation from Payments & Trust, and holding back Claude Code and write-access connectors for that group protects the constraint without significantly impacting adoption. Your own answer may differ, as long as it traces to your rollout objective.